**Q: I'm building a dropdown so teammates can choose a 5-series Opus, Sonnet or Haiku model for a Claude Managed Agents agent. What are the valid entries?**

Seven IDs belong in that dropdown for the Claude Managed Agents beta:

| Family | Supported 5-series IDs |
| --- | --- |
| Opus | `claude-opus-5-6`, `claude-opus-5-5`, `claude-opus-5` |
| Sonnet | `claude-sonnet-5-6`, `claude-sonnet-5-5`, `claude-sonnet-5` |
| Haiku | `claude-haiku-5-5` |

Hard-code the list and avoid generating it by combining families with version numbers. Opus and Sonnet each have three supported versions, whereas the only 5-series Haiku is `claude-haiku-5-5`. In the Python SDK, pass the selected value as `model` to `client.beta.agents.create`.